**Preserved thinking and turns added during async compaction**

Preserved thinking matters to background compaction (Claude Messages API beta, header `compact-2026-09-04`) because of the turns that land while the summary is being written. Those turns are kept turns: they stay in the history after the compaction block replaces the earlier messages. An application that sends thinking blocks back on a model with preserved thinking should not assume that the thinking inside them always survives. It remains valid only for as long as the conditions for kept thinking hold.